**Quick check: the browser-use-demo display is 1920x1080, correct?**

Correct. The `browser-use-demo` quickstart in Anthropic's `claude-quickstarts` repository, a reference implementation of browser automation with Claude and Playwright, sets its display resolution to 1920x1080, a 16:9 aspect ratio. The demo's README gives the reason as optimal coordinate accuracy. For more options and for details on coordinate scaling, the README points to the `.env.example` file in the demo's directory. That is the same file you copy to `.env` during setup, when you add your `ANTHROPIC_API_KEY`.